**How many agents a Managed Agents lead can list**

Twenty unique agents for delegation, and another twenty for dynamic workflows (programs that run many agents in the background): those are the caps in Claude Managed Agents multiagent orchestration, a beta feature. They count distinct listed agents. A lead may call several copies of the same subagent, as long as the session stays within its thread limit. The first cap applies to `subagents.predefined_agents` and the second to `workflows.predefined_agents`, under the `multiagent_20261001` type that Amazon Bedrock doesn't accept.